**My MCP servers won't connect in Claude Desktop on Windows**

*I flip the toggle for an MCP server and nothing happens, and another one just fails to connect. How do I narrow this down?*

For unresponsive MCP server toggles or failed connections in Claude Desktop on Windows, go through four checks:

1. Confirm the server is configured properly in your settings.
2. Restart the app.
3. Open Task Manager and verify that the server's process is actually running.
4. Read the server's logs and look for connection errors.